The `slab/` and `safeguards-data/slab/` paths in a platform's bucket show whether an Enterprise Frontier Safeguards (EFS) setup on Claude Platform works. After the platform sends test requests, new objects under either path mean success. Real traffic starts only once 10 minutes have passed since the first new object. If nothing shows up, there are checks to follow for an Amazon S3 bucket and for a Cloud Storage bucket.